To avoid repeating an instruction to Claude in a workspace channel, a team member can ask Claude to remember it. A message that begins "Remember for this channel:" and asks for direct links to the event spreadsheet in answers is one example. Claude stores the instruction and can also retain important details from the conversation it follows. This memory is a feature of Claude Tag, offered on Team and Enterprise accounts for workspaces such as Slack.